**Briefing: the status of AirOps' agent runtime**

AirOps is a North American software startup that helps marketing teams understand how their brands appear in AI search and create content that wins more visibility. Its product moved from a workflow tool to an agent runtime, built on Claude and the Claude Agent SDK, a collection of tools for building agents on top of Claude Code. In that runtime, agents follow "playbooks," execution instructions that Claude interprets in order to decide which AirOps tools to call.

**Release stage.** When Anthropic published its AirOps customer case study, the runtime was in alpha. The alpha customers named there included Ramp, Carta, Klaviyo, LegalZoom, Xero, Vanta, and AssemblyAI. General availability was planned for May 2026.

**Direction.** The case study describes AirOps as building toward a future in which its agents go beyond surfacing gaps in AI search visibility and act on those gaps autonomously. That plan kept people involved, with the right human checkpoints built in. It was presented as a goal the company was working toward.

**Development experience.** AirOps CEO Alex Halliday contrasted the Agent SDK with the orchestration frameworks the company had used earlier, which he called brittle: setup decisions sometimes required full refactors, and testing different configurations took enormous effort. "Development with the SDK was straightforward and more powerful," he said. "Time to quality went from 60 hours to 5 hours." The case study also reports that AirOps went from its initial SDK prototype to production in weeks.